Leadfeeder is a service that reports on visitors to a user's website at the level of companies. According to its plugin listing on the Claude marketplace, it shows two things: which companies are on the site, and how well each of them fits the user's ideal customer. The Leadfeeder plugin for Claude builds on this information to help turn those visiting companies into pipeline.